**Q: Someone told me Anthropic's prompt engineering tutorial was just a spreadsheet. Was that really the only version?**

The spreadsheet was one of two. As of July 2, 2024, Anthropic offered a GitHub tutorial that covered prompt engineering concepts with examples, and a Google Sheets tutorial that was described as a lighter-weight version. The person you spoke to was probably thinking of the Google Sheets one. For concepts worked through with examples, the GitHub tutorial was the one to pick, while the Google Sheets version suited someone who wanted something lighter.

Both were named in a reference answer in the evaluation of the Claude Cookbook's retrieval augmented generation guide, published on that date.